**My understanding is that the Porkbun MCP server is read-only, good for looking up domains but not for changing anything. Correct?**

No, the Porkbun MCP server both reads and makes changes. Through it, an AI assistant can register, renew and transfer domains, and it can manage DNS and DNSSEC records. It can also retrieve SSL bundles. On the configuration side, the assistant can set up nameservers, glue records, URL forwarding and domain contacts. The server is Porkbun's official one, listed as a plugin in the Claude marketplace, and it works by exposing the Porkbun v3 API as native tools for AI agents. Tool names such as `register_domain`, `renew_domain`, `transfer_domain` and `update_nameservers` show the actions that alter an account.